The Claude Files API covers four kinds of work. It uploads files to Anthropic's storage and assigns each one a `file_id`. It downloads files that skills or the code execution tool have created. It lets Messages requests reference a stored file by `file_id`. Finally, it manages stored files through list, retrieve, and delete operations.